**Command behavior that breaks a Claude Code plugin install**

A non-zero exit code, a run that outlasts the `timeout` field, or output that isn't a single absolute path will each make Claude Code fail a plugin install or update. The tool succeeds by finishing the whole plugin directory first, writing that directory's absolute path as its only stdout line, and exiting 0 in time. It is free to report a different path on a later run. These requirements govern the command in a `command` plugin source, a `marketplace.json` source type for plugins that a local tool produces.